**Porting Okta federation code to another language**

Rewriting a service that authenticates to the Claude API through Okta Workload Identity Federation means renaming the place where the Okta token enters the Anthropic SDK, because each language spells it differently. Go code hands it to `option.WithFederationTokenProvider()`. A Java program uses `IdentityTokenConfig`, while Rust calls `.identity_token()`. In PHP the option is `identityProvider`, and in C# it is `IdentityTokenProvider`. TypeScript writes `identityTokenProvider`, and Python writes the same words in snake case as `identity_token_provider`.